An architect named Ifeoma runs Claude Desktop on third-party (3P) against Amazon Bedrock, where Web Search isn't available natively. Her colleagues paste search results into conversations by hand. She would like a centrally run search service, and her team already works in AWS.

A remote search MCP server fits: a search server, speaking the Model Context Protocol, that is added as a remote entry in `managedMcpServers`. She has two routes. One is a server that her organization hosts itself. The other is Amazon Bedrock AgentCore Gateway with the Web Search target enabled, configured for JWT authentication through the organization's identity provider. AgentCore is available in commercial AWS regions.

The search backend is whatever that MCP server exposes. Choosing a remote server doesn't by itself keep search inside the organization's boundary; that depends on where the server is hosted.